**`POST /v1/organizations/external_storage` with curl, for Amazon S3**

`POST /v1/organizations/external_storage` is the Claude API beta endpoint that registers a bucket in the organization's own cloud account as External Storage. This curl call registers an Amazon S3 bucket, authenticates with a Bearer API key, sends the required `efs-2026-10-01` beta header and binds the storage to a user profile, a binding that can't be changed later:

```bash
curl https://api.anthropic.com/v1/organizations/external_storage \
    -H 'Content-Type: application/json' \
    -H 'anthropic-version: 2026-10-21' \
    -H 'anthropic-beta: efs-2026-10-01' \
    -H "Authorization: Bearer $ANTHROPIC_API_KEY" \
    -d '{
          "provider_config": {
            "account_id": "111122223333",
            "bucket_name": "acme-safety-retention",
            "region": "us-east-1",
            "type": "aws"
          },
          "user_profile_id": "uprof_01SDCCSbTxrXDpWc1phhtcfK"
        }'
```